Repeating four `-H` flags on every curl command gets tedious in a script that makes several calls to Claude Managed Agents (beta). Bash can keep the flags in one array, named `HEADERS` here, and splice them into any request through the expansion `"${HEADERS[@]}"`:

```bash
HEADERS=(-H "Content-Type: application/json" -H "x-api-key: $ANTHROPIC_API_KEY" -H "anthropic-version: 2026-10-21" -H "anthropic-beta: managed-agents-2026-04-01")

curl -X POST https://api.anthropic.com/v1/sessions \
  "${HEADERS[@]}" \
  -d '{
    "agent": "agent_abc123",
    "environment_id": "env_abc123",
    "async_tools": { "type": "enabled" }
  }'
```